**Designing our WIF layout from scratch. Any trap in how Claude federation issuers and rules get paired up?**

One trap is worth designing around. In Workload Identity Federation (WIF), an issuer (`fdis_...`) registers your OIDC identity provider, and rules reference it. Once an issuer backs a rule whose `oauth_scope` is neither `workspace:developer` nor `workspace:inference`, say `org:admin` or `workspace:manage_tunnels`, OAuth callers of the Admin API lose the ability to update that issuer.

This matters for the bootstrap rule, the one that lets a workload manage your federation configuration. If it shares an issuer with workspace-scoped rules, that shared issuer can no longer be updated from code. Anthropic suggests considering a dedicated issuer for the bootstrap rule, which keeps the issuers behind your workspace-scoped rules updatable through the API.